A warehouse team automates shipping labels in a desktop application. Runs keep stalling at the carrier field, a long drop-down list, and at a narrow scrollbar beside the address table. The developer is considering hard-coding pixel positions for each list entry.

There is a simpler thing to try with the computer use tool, Claude's screenshot, mouse, and keyboard interface to a desktop. Anthropic's guidance says some UI elements, dropdowns and scrollbars among them, might be tricky to manipulate with mouse movements, and suggests prompting the model to use keyboard shortcuts. In the `computer_toolset_20260801` toolset, key presses arrive as calls to the `key` member, which the application runs. This one presses Tab four times:

```json
{
  "type": "tool_use",
  "id": "toolu_01Sb4g7TkY9wLu3pX6zM8eQc",
  "name": "key",
  "toolset_name": "computer",
  "input": { "text": "Tab", "repeat": 4 }
}
```